**Where do personal notes for Claude Code go if the team shares one CLAUDE.md?**

*I thought there could only be one of these files per repo, so anything I add ends up in front of my teammates.*

Claude Code supports several CLAUDE.md files, the notes files that Claude reads automatically, each with its own scope:

- **Project**: checked into git and shared between engineers.
- **Local**: not checked into git, meant for your own particular notes to Claude.
- **User**: used across all of your projects.

Your personal notes for this repository belong in the Local scope, which stays out of git. Conventions that the whole team should share go in the Project file, and preferences you want applied everywhere go in the User file.